**What environment settings and request headers does the commerce-agents quick start use for the hosted shopping agent?**

The Managed Agents (beta) quick start in Anthropic's commerce-agents repository creates a cloud environment with limited networking. The networking block sets `allow_mcp_servers` to true and lists your host under `allowed_hosts`. The request goes to `https://api.anthropic.com/v1/environments`:

```bash
H=(-H "content-type: application/json" -H "x-api-key: $ANTHROPIC_API_KEY"
   -H "anthropic-version: 2023-06-01" -H "anthropic-beta: managed-agents-2026-04-01")
curl -sS https://api.anthropic.com/v1/environments "${H[@]}" -d '{"name": "commerce",
  "config": {"type": "cloud", "networking": {"type": "limited", "allow_mcp_servers": true,
             "allowed_hosts": ["<YOUR_HOST>"]}}}'
```

Besides the content type, the headers are `x-api-key` with your API key, `anthropic-version: 2023-06-01`, and `anthropic-beta: managed-agents-2026-04-01`. The quick start reuses the same headers for its request to the sessions endpoint.